The Security posture page is part of Organization settings in claude.ai. It compares an organization's Claude settings with the security controls that Anthropic recommends. Its role is reporting only: Security posture describes how the settings stand and never modifies them. Two names refer to the same place. The item in the sidebar reads **Security posture**, while the heading on the page that opens reads **Security Center**.